Error rates, latency and DB connection monitoring are what one Claude Agent SDK cookbook agent queries from Prometheus using PromQL. Its tools, 12+ of them spanning metrics, infrastructure, diagnostics and documentation, come from a Model Context Protocol (MCP) server that is run as a subprocess speaking JSON-RPC. Teams that want PagerDuty or Confluence can add them as optional extensions, because MCP tools can be registered conditionally. This setup belongs to the Site Reliability Agent, recipe 03 in the `claude_agent_sdk` folder of the Claude Cookbooks.